Moving a workspace to Enterprise Frontier Safeguards does not make batches usable there if the organization has a Legacy Zero Data Retention (ZDR) arrangement. With that arrangement, batch work is unavailable wherever Anthropic Human Review, the examination of automated safety findings by Anthropic's reviewers, is off. An affected team calls the Messages API or submits from a workspace with the review on. Organizations without the arrangement can use the Batch API with the review off.